`tool_use_id` ties together the two blocks that represent a web fetch in a Claude Messages API response. The `server_tool_use` block has an `id` such as `srvtoolu_01234567890abcdef`, the `name` `web_fetch` and the `url` inside `input`. The `web_fetch_tool_result` block repeats that `id` as its `tool_use_id`. Within it, a `web_fetch_result` object provides the `url`, a `retrieved_at` timestamp and a nested `document` block, whose `source.data` holds the page text.